`git show HEAD:CLAUDE.md`, run through Python's `subprocess.check_output` with `text=True`, supplies the last committed text of `CLAUDE.md` for a token comparison. The working copy comes from `open("CLAUDE.md").read()`. The Claude API's `count_tokens` endpoint is stateless, so the Anthropic Python SDK script counts each text separately for `claude-opus-5-6` and prints the difference.

```python
from anthropic import Anthropic
import subprocess

client = Anthropic()
def count(text: str) -> int:
    return client.messages.count_tokens(
        model="claude-opus-5-6",
        messages=[{"role": "user", "content": text}],
    ).input_tokens

before = subprocess.check_output(["git", "show", "HEAD:CLAUDE.md"], text=True)
after = open("CLAUDE.md").read()
print(count(after) - count(before))
```